**Allowed characters in a plugin's name and description**

A plugin `name` in a Claude marketplace must start with a lowercase letter or digit, followed by 1 to 63 lowercase letters, digits or hyphens, as written in the pattern `^[a-z0-9][a-z0-9-]{1,63}$`. Neither `name` nor `description` may contain hidden Unicode such as zero-width characters, a BOM or bidi controls. In the `validate-plugins` GitHub action from anthropics/claude-plugins-community, the name pattern is invariant I11 and the hidden-Unicode ban is invariant I10.